A book publisher runs a manuscript tracker and a rights catalog on its private network. With the link to claude.ai up, the engineer hopes that a single address will expose both to editors.

A Claude Enterprise MCP tunnel doesn't work that way: each MCP server behind it needs one custom connector in claude.ai, so the publisher needs two. A connector URL joins three parts, which are the route name, the tunnel domain shown on the tunnel's page, and the server's path. A route named `docs` on a server with the path `/mcp` gives an address like this:

```
https://docs.abc123.tunnel.anthropic.com/mcp
```

Connectors aren't repeated for each install. If the publisher later sets up another install of the same tunnel, any server that already has a connector is skipped.